# Design note: where trust is established in a Claude Enterprise MCP tunnel

A Kubernetes deployment of the MCP tunnel stack depends on several separate checks, and different people are responsible for them.

**The software.** Anthropic's release workflow signs the Helm chart and two images: `tunnel-gateway`, which is the proxy, and `tunnel-client`. Those signatures are not enforced by Helm, Argo CD, or Docker. The engineer verifies them with cosign 3 or later, and repeats the verification before every install and every upgrade.

**The proxy's certificate.** `mcp-proxy` needs a server certificate from a certificate authority (CA) that the tunnel trusts. The stack's setup component can generate the CA and the certificate together, then register the CA with an Owner's setup token. It does so through the tunnel certificate API, which is in beta. A team can supply its own certificates instead.

**The handoff between people.** An Owner creates the tunnel in claude.ai by clicking **Create tunnel** under **Organization settings > Tunnels**, and the name entered there can't be edited afterward. The Owner gives the engineer two identifying values: the **Tunnel ID**, prefixed `tnl_`, and the **Domain**, in a form like `abc123.tunnel.anthropic.com`. Tokens travel through the organization's secrets manager.

**The MCP servers.** Each server reached through the tunnel must require OAuth. The proxy doesn't authenticate its caller, so any process that reaches the proxy can reach the servers. Beyond OAuth, the servers must use the Streamable HTTP transport and stay within the limits for MCP servers.